`unrestricted` is the other networking mode for a Claude Managed Agents environment, alongside `limited`. It applies when the sites a job reads cannot be listed in advance. The mode gives full egress, meaning outbound network access, to the whole sandbox and not only to the `web_search` and `web_fetch` tools. Anyone who chooses it should keep secrets and sensitive files out of the sandbox.